**Q: New to this pattern. In Anthropic's water bottle example, what did the "lifestyle-emotional" worker write?**

It wrote a short narrative addressed to the reader as "you". In the Claude Cookbook orchestrator-workers tutorial (December 19, 2024), an orchestrator LLM chooses subtasks and worker LLMs carry them out. For the lifestyle-emotional subtask, the orchestrator asked for an inspirational, story-driven description tied to environmental values, personal identity and sustainable living.

The sample output was headed "More Than Hydration. A Daily Ritual of Change." It called the bottle "your companion in a quiet revolution" and closed with "Welcome to the movement. Welcome home." Where the technical worker in the same run listed specifications, this one used flowing prose about values, identity and joining a movement.